**Sketching function signatures for my Managed Agents SSE loop in Rust. Do the approval function and the custom tool runner get different inputs, and will I need an extra crate?**

They get identical inputs. When you stream Claude Managed Agents session events over SSE (server-sent events) with the Anthropic Rust SDK's beta methods, you write two functions, `approve` and `run_custom_tool`. Each takes the tool's name and the tool's input, and the input is a `serde_json::Value`. The loop calls them like this:

```rust
let allowed: bool = approve(&call.name, &call.input);
let output: String = run_custom_tool(name, input); // name: &str, input: &serde_json::Value
```

You do need one crate. Add it with `cargo add serde_json`. While writing `approve`, have it ask a person or apply your own rule, deny when the run is unattended, and never allow every paused call.